Anthropic's go-to-market employees can catch publicity rights concerns, overstated claims and statistical accuracy problems before they file a ticket with the legal queue. They paste a draft into a tool pinned in Slack, where Claude flags each issue as low, medium or high risk and proposes fixes. Claude works from a skill, a file holding the legal team's review framework and historical guidance. Anthropic's December 2025 article calls this self-service system the Marketing Material Self-Review Tool.